**Catching polls that fail from the start**

Polls on a Claude Code self-hosted runner can fail from the very beginning, and a poll-age alert alone doesn't cover that case. Until one poll has succeeded, the runner's `/healthz` response gives `null` for `last_poll_at` and for `last_poll_age_ms`. Operators of self-hosted environments, the Team and Enterprise public beta in which runner processes execute cloud sessions on their hosts, close this gap with a second alert on a Prometheus series: `claude_code_self_hosted_runner_poll_errors_total`.